**A returning customer doesn't need a new profile**

Suppose a customer disconnected an app last month and now wants their Claude organization to pay for its usage again. The developer can reuse the existing profile for the new link. Until that happens, the developer's User profiles page labels the profile **Unlinked**, the status that Linked billing (Claude Platform, beta) shows for a customer whose connection has ended.